**Cleared turn-scoped message: zero tokens, still in history**

In the Claude Messages API, a turn-scoped system message (`clear_at: "next_user_message"`, beta header `mid-conversation-system-clear-at-2026-08-21`) becomes cleared as soon as a `role: "user"` message follows it somewhere in `messages`. From then on the model no longer receives its text. Counting tracks what renders, so the cleared message adds no input tokens to the response's usage, and a token count of the request leaves it out as well. It has not left the conversation, however. Every later request must include it at the same position with exactly the same text.